`Anthropic.Foundry` is the NuGet package that contains `AnthropicFoundryClient`, the C# client for calling Claude through Microsoft Foundry. It is one of the separate platform packages of the Anthropic C# SDK. To authenticate, use `AnthropicFoundryClient` with `DefaultAnthropicFoundryCredentials.FromEnv()`, or hand it explicit credentials from your own code. Either option is supported.